**One server file, several plugins**

Suppose two Claude Code plugins in one marketplace need the same MCP or LSP server definition, and you would like to keep a single copy of the file. Pointing each plugin at it with a path containing `..` fails, since Claude Code skips server files whose paths have a `..` part and shows a `path not read` message. Instead, place a link to the file inside each plugin. That link is a symlink, and it has to follow the marketplace symlink rules.